**The four `input_tagging` values**

`input_tagging`, set in a Bedrock upstream's `guardrail` block, decides where the Claude apps gateway tags text for an Amazon Bedrock guardrail. It needs Claude Code v2.1.316 or later on the gateway server and takes one of these values:

- `last_message` tags the `user` messages since Claude's last reply.
- `user_messages` tags `user` messages.
- `all_messages` tags `user` and `assistant` messages.
- `all_messages_and_system` tags the system prompt and every message, including mid-conversation system messages.